**My deploy script waits until the storage destination flips to Active, then opens the floodgates. Good enough?**

That gate is too early. For an Enterprise Frontier Safeguards (EFS, in beta) customer-owned bucket, **Active** (`active` in the Admin API) means at least one workspace is set to use the bucket. The status can appear before a single object has arrived, so it isn't evidence that data is being stored there.

Gate on the bucket's contents instead. Send test requests with no sensitive data, then look for objects under `slab/`, where Sealed Safety Data lands. On Cloud Storage:

```bash
gcloud storage ls gs://acme-claude-retention/8a3f2c1e-5b7d-4e9a-a1c6-2f4e8d0b7c35/safeguards-data/slab/
```

After new objects appear, wait 10 more minutes before sending real traffic.